"What even counts as one of these?" asked Devraj, a contractor handed a travel-booking codebase and told to list its AI helpers. Some were classes, some were nodes in a graph, and one lived behind a server connection.

The audit step of the skill in Anthropic's single-agent-loop-kit settles this with a definition. A subagent is anything with its own system prompt and its own model loop or context that another agent or a router calls. To find them, the step says to look for:

- prompt files and prompt strings, and the code that sends them
- agent classes, graph nodes, handoff or delegate tools, and "agents as tools"
- agents exposed to the main agent through MCP

Devraj's classes, his graph nodes and the helper reached through MCP all go on the list if they meet that definition.